**Configuration review: a proposed OneLogin change for the Claude app**

*Context: a Console organization provisions Claude seats through OneLogin SCIM, and people cannot reach them via SAML SSO. The same review holds for Enterprise plans. Claude pairs logins with seats by exact email match.*

**Proposed change**

- SAML email attribute (SSO tab): switch to Email
- SCIM email parameter (Parameters tab): leave on a custom user field
- Next step if logins still fail: message Support that "SSO is broken"

**Comment 1: the change covers half the problem.** OneLogin treats the SAML attributes and the SCIM parameters as independent settings. Editing the SSO tab leaves the Parameters tab as it was. Set the SCIM email row's Value to Email as well, so both use one field, and click "Save."

**Comment 2: drop the custom field.** A mapped custom field can be blank for some people. Username is no better a substitute when it holds a short name or employee ID. The standard Email field is recommended for SCIM and SAML because it is designed to contain a valid email address.

**Comment 3: add a full re-sync.** Existing records change only after one, not after an incremental sync.

**Comment 4: make the Support request usable.** Anthropic Support needs the organization's domain, the affected person's email and screenshots of the attribute mappings. The situations that call for it are:

- attributes that appear identical while access still fails
- a need to confirm the email Claude recorded at SCIM provisioning
- cleanup of ghost accounts (wrong-email seats) or rogue free organizations
- out-of-seats errors despite available contracted seats